With a weekend hackathon starting, Omar wants a working project skeleton for searching sports footage, and he would prefer to skip building it from an empty folder. The Pixeltable plugin in the Claude marketplace has a slash command, a short typed instruction beginning with a slash, that creates a starting point:

```
/scaffold
```

This command generates a new Pixeltable project from a template. The templates include knowledge bases, chat agents, audio transcription, video search and more. Video search is the one that matches Omar's footage. His teammate, who wants to turn post-game interviews into text, could run `/scaffold` too and look to the audio transcription template. The command is one of two in the Pixeltable plugin; the other, `/add-provider`, handles integrating an AI provider.